Dmitri maintains an inventory connector for a furniture maker. The MCP server is behind an MCP tunnel, and employees are supposed to be signed in automatically. Reading his token logs, he sees that the server name Claude sends differs from the internal hostname he published.

His setup uses Enterprise Managed Auth, the Claude Team and Enterprise feature in which Claude exchanges a signed identity assertion for an access token instead of showing a consent screen. The `resource` value names the MCP server that the access token is for.

For a tunneled server, the value to publish as `resource` is the connector's tunnel URL, such as `https://docs.abc123.tunnel.anthropic.com/mcp`. When the Protected Resource Metadata names an internal hostname, Claude sends the origin of the connector's tunnel URL instead. With Claude-issued assertions, an origin that isn't published fails the **Resource** check. Dmitri replaces the internal hostname with the tunnel URL.